**A mangled or foreign profile ID**

An ID that got malformed on its way into a request, or one copied from another organization's user profiles, can't be used to name a customer in linked billing, the Claude Platform beta for billing customers' Claude organizations. The Claude API refuses it with `400 invalid_request_error` and attaches no error code. Inspect the `anthropic-user-profile-id` header, and send the user profile ID that your organization has for the customer.